# Zoom REST API rate limits by plan and category

Anthropic's knowledge-work-plugins repository on GitHub contains a partner-built Zoom plugin, under `partner-built/zoom-plugin`, that helps Claude plan, build and debug Zoom integrations. Its `rest-api` skill includes a concept page titled "Rate Limiting Strategy", which lists Zoom API rate limits by plan and category and describes ways to handle them in production.

The guide's first rule concerns scope. Zoom's rate limits are per-account, so all users and all apps on one account share them.

Two things determine the limit on a request: the account's plan and the endpoint's category. The plans are Free, Pro and Business+, where Business+ covers Business, Education, Enterprise and Partners accounts. For the main REST API, the guide gives these figures:

| Category | Free | Pro | Business+ |
|---|---|---|---|
| Light | 4/sec, 6,000/day | 30/sec | 80/sec |
| Medium | 2/sec, 2,000/day | 20/sec | 60/sec |
| Heavy | 1/sec, 1,000/day | 10/sec | 40/sec |
| Resource-Intensive | 10/min, 30,000/day | 10/min | 20/min |

On the paid plans, Heavy and Resource-Intensive requests also share one combined daily limit: 30,000/day on Pro and 60,000/day on Business+. Resource-Intensive is the only category measured per minute rather than per second.

Sample endpoints show how the categories are assigned. Get A Meeting, Get Meeting Recordings, Add Meeting Registrant and Update A Meeting are Light. Create Meeting, List All Recordings, Get Past Meeting Participants and List Meetings are Medium. Get Daily Usage Report and List Devices are Heavy. On a Pro account, then, Get A Meeting falls under the 30/sec limit, List Meetings under 20/sec, and List Devices under 10/sec plus the shared daily total.